Every request from Aiko's equipment-manual assistant carries the same long manual, and she had hoped that identical text would become quicker to handle after a while. Her requests contain plain text blocks with nothing else on them.

What she wants is prompt caching in the Claude API, which stores context so that later calls reuse it. The Claude Cookbook tutorial from August 14, 2024, using `claude-sonnet-4-5`, turns it on by adding a `cache_control` parameter to the content block that should be cached. Its baseline call omits that parameter and is non-cached. In the Python SDK the difference is one key:

```python
# Not cached
{"type": "text", "text": manual_text}

# Cached
{"type": "text", "text": manual_text, "cache_control": {"type": "ephemeral"}}
```

Aiko should expect the first marked call to create the cache entry and the following identical ones to read from it.